The sample security-review prompt in Anthropic's "Skills explained" guide (March 5, 2026) opens with "Please conduct a comprehensive security review of this code." It lists vulnerability types to check, including injection flaws, authentication and authorization issues, broken access control and cryptographic failures. For each issue it requests a severity level (Critical/High/Medium/Low), the location in the code, an explanation of the risk, a specific fix and best practice guidance. A placeholder holds the code context. The prompt also asks about OWASP Top 10 vulnerabilities and dependencies with known vulnerabilities, and wants findings prioritized by severity and potential impact.